The page at claude.ai/customize/connectors is where you reconnect a connector that was delivered to a Claude Code cloud session and needs authorizing again. Such a connector gives the session access to a remote Model Context Protocol (MCP) server, and the cloud session uses the authorization you granted in claude.ai. The full address is https://claude.ai/customize/connectors.